Moving data without surprises is one of the outcomes promised by a Claude-powered enterprise transformation product. Three steps are automated for this purpose: mapping the data, cleansing it and validating it. The product also comes with governance and audit trails built in. These are the data migration features that Tessera AI describes in its listing on the Claude Marketplace.